Twice a year, a retirement plan consultant reads the big-picture forecasts that investment firms publish, and he usually finishes with questions the report leaves open. This time he wants to keep asking after the first read. With the Capital Group plugin for Claude, listed in the Claude Marketplace, he can explore Capital Group's Outlook, which comes out twice yearly, and then ask follow-up questions to dig deeper into its themes, opportunities and risks.

The order is simple: he first explores the Outlook inside Claude, then asks about whichever theme, opportunity or risk matters to the plans he advises, such as a risk the Outlook raises that he wants to understand before a trustee meeting. Access depends on holding a Capital Group Capital Ideas Pro account, which the plugin requires.